**Glossary for leaving the MCP tunnels research preview (Claude Enterprise)**

**Access to MCP tunnels.** An organization obtains this through its Anthropic account team. Research preview access is not carried forward. On a research preview tunnel's page, a **Beta** badge or a **Beta token** indicates that the organization has access, and the absence of both means that it has to ask.

**`3.0.0-alpha` release.** An alpha version of the Helm chart, with values and image names that differ from later releases. The account team supplies the upgrade steps and is contacted before anyone creates a token or upgrades. The tunnel's ID, domain and connectors are retained, although long calls can be cut during the upgrade.

**IP allowlist.** An organization setting that covers connect tokens, so an install that uses a connect token needs an entry. The token of a research preview tunnel is outside its reach, and the allowlist does not restrict where that token works.

**`mcp-tunnel-3`.** The install name given to the tunnel that replaces one marked "This is a beta tunnel". It belongs to the new install only, which runs next to the old one, keeps its files in a separate directory, and is set up with Helm or Docker Compose as far as the test tool call. A removal command that includes this name, or that runs in that directory, affects the new install.

**Tunnels API key.** A key that some installs were made with. Helm records it in release history Secrets, from which it remains recoverable until revoked. An Owner or Primary Owner revokes it before the migration starts and after each later use, through **Manage keys** under **Tunnels API** in **Organization settings > Tunnels**.